If Claude Sonnet 5 formats the opening section of a document as asked and leaves the remaining sections alone, the likely cause is a prompt that never said how far the rule extends. Adding a line such as "Apply this formatting to every section, not just the first one" names the reach directly. Whenever broad application of an instruction is needed from Claude Sonnet 5, the technique is to state the scope explicitly.